Shoppers on a mattress company's site often arrive with several browser tabs open and ask the support chat, "How does yours compare with the other foam ones?" The company wants its Claude chatbot to describe its own mattresses, trial period and delivery options, and to leave other brands out of the conversation.

Anthropic's customer support agent guide includes a guardrail for that goal: avoid mentioning competitors. The method is a competitor mention filter, which the developer implements so that the chatbot does not mention any competitor's products or services. The reason is brand focus. The filter covers services as well as products, so a rival's delivery or removal service stays out of replies just as its mattresses do. It is one of several steps that strengthen the chatbot's input and output guardrails.